Print statements with timestamps are scattered through the code of a language-school app that grades short essays using the Claude API. The developer added them to learn why feedback arrives late. They give him raw durations, but he still has to guess which fix to try, and he worries that a quicker setup would produce shallower grammar comments.

The Claude API skill has a command that addresses both halves of his problem. He runs it in Claude Code:

```
/claude-api latency-optimize
```

Its first job is measurement: it finds where the application spends time waiting for the Claude API. Its second job is testing: it tries changes meant to shorten that wait without lowering output quality. The command therefore goes past the timing that his print statements supply, and the quality condition speaks to his concern about the essay feedback students receive.